**Our name generator produced `claude_retention_store-`. OK for EFS?**

It breaks two rules: underscores aren't among the allowed characters, and the name ends in a hyphen. For an Amazon S3 bucket registered through the Claude Admin API for Enterprise Frontier Safeguards (EFS, in beta) customer-owned storage, `provider_config.bucket_name` may contain only lowercase letters, digits and hyphens. Dots are excluded. The length runs from 3 to 63 characters, the first and last characters must each be a letter or digit, and the name has to be globally unique. A name like `acme-claude-retention` has the right shape. Have the generator check one more thing: if the setup file from the Claude Console will create the bucket, avoid the name of any bucket that you already own.